**Q: What's in Section 10 of the NIH/FDA protocol template in Anthropic's clinical-trial-protocol skill?**

Section 10 is Supporting Documentation and Operational Considerations. Its first part, 10.1 Regulatory, Ethical, and Study Oversight Considerations, has 12 subsections, numbered 10.1.1 to 10.1.12 in this order: Informed Consent Process, Study Discontinuation and Closure, Confidentiality and Privacy, Future Use of Stored Specimens and Data, Key Roles and Study Governance, Safety Oversight, Clinical Monitoring, Quality Assurance and Quality Control, Data Handling and Record Keeping, Protocol Deviations, Publication and Data Sharing Policy, and Conflict of Interest Policy. Three more parts follow 10.1: 10.2 Additional Considerations, 10.3 Abbreviations and 10.4 Protocol Amendment History. After those comes Section 11, References.